**How to wait for a Westlaw Deep Research report**

The `cocounsel-legal:deep-research` skill in the CoCounsel Legal plugin gives Claude a procedure for the period between starting Westlaw Deep Research and receiving its result. The procedure relies on polling, which means asking the server for the current status at intervals. The `conversation_id` used below is the identifier returned when the research was started.

1. Call `legal_research_check_deep_research_status(conversation_id)`.
2. If the research is neither complete nor failed, read `next_action_poll_backoff_ms` from the response. This field gives the waiting time in milliseconds.
3. Compare `percent_complete` with the previous check. When it has not changed across two consecutive checks, add 5 seconds to the wait.
4. Run a Bash `sleep` for that time. This step is never skipped, because the skill says never to make status checks back-to-back without sleeping.
5. Poll again, and keep going until `is_terminal` is true.

Suppose, for illustration, that a response carried a backoff of 8000 milliseconds. Claude would sleep for 8 seconds. If `percent_complete` had also stayed the same across two consecutive checks, the sleep would be 13 seconds.

The skill separates this loop from what the user reads. Claude is told to communicate in plain language, as if narrating the research process. An update goes to the user only when there is something new to say, meaning that a step has completed or a new step has started. A poll that returns the same status as before produces no repeated message.